While reviewing a colleague's browsing agent, a security engineer named Dele tries an address with one leading space: `" file:"` followed by a path. The scheme check does not recognize it as a `file:` address, because the string starts with a space. A browser, or a `strip()` call in the driver code that controls the browser, drops whitespace and control characters before the scheme is read, so what opens could differ from what was checked.

The agent uses the Anthropic Python SDK's browser toolset (`browser_toolset_20260801`), whose `url_policy(context, url)` receives each `navigate` address untrimmed. Dele's fix is to refuse such addresses before any scheme check runs:

```py
import re
from anthropic.tools import ToolError

if re.search(r"[\s\x00-\x1f\x7f]", url):
    raise ToolError("blocked: the address contains whitespace or a control character")
```

These lines go at the top of the policy function, where raising `ToolError` refuses the navigation.